**Setting up a scheduled task in Claude**

*Where do I set a Claude task to run on a recurring basis? I'd like a finance report drafted regularly but can't find the steps.*

Describe the task to Claude along with how often it should run. Claude proposes a schedule; review it, then click **Schedule**. If no proposal appears, open **Scheduled**, click **New task**, and choose **Create with Claude**. Once the task exists, open it and check its approval mode, because scheduled tasks have their own mode and a new one may be set to act without asking. Also keep in mind that these tasks run unattended, and Claude's safety guidance says not to schedule ones that access sensitive files.